A prompt that measured 10,000 tokens on Claude Haiku 4.5 comes to roughly 13,000 after an upgrade to the current Haiku, with no change to its wording. The increase of about 30% comes from how the text is counted. Its cause is the newer tokenizer in Claude Haiku 5.5, and any token estimate made on the older model needs to allow for it.